**Quick rules check: does the final assistant turn still have to begin with a thinking block?**

That depends on which thinking mode the Claude API request uses. With extended thinking, where `thinking.type` is `"enabled"` and `budget_tokens` is set, the final assistant turn must start with a thinking block. With adaptive thinking, where the type is `"adaptive"`, that turn can start with any block.

So a Claude Sonnet 4.6 or Claude Opus 4.6 integration is bound by the rule while it sends a budget and is free of it after migrating. Requests to Claude Haiku 4.5 and Claude Opus 4.5 that use thinking remain under the rule, because extended thinking is the only mode those models offer.